**Q: We moved to GCC High and our LLM gateway flow in Claude Desktop on 3P is still set to `broker`. What do I change?**

Switch to the system browser, since brokered sign-in doesn't support GCC High or DoD tenants for this feature. In `inferenceGatewayOidc`, set `issuer` to `https://login.microsoftonline.us/TENANT_ID/v2.0`. Then set `inferenceGatewayOidcAuthFlow` to `browser` or leave it unset, and register the redirect URI `http://127.0.0.1/callback`.

Amazon Bedrock follows the same steps with `inferenceIdpOidc` and `inferenceIdpAuthFlow`, and Workforce Identity for Google Cloud's Agent Platform uses `inferenceVertexWorkforceOidc` and `inferenceVertexWorkforceAuthFlow`.

Review your Conditional Access policies too. If one requires a compliant or managed device, browser sign-in meets it only when the browser is integrated with device identity.